Before archiving records, a cleanup script at a fitness-tracking app converts some text values to numbers and renames event types to a house style. Checking the tidied file now produces failures. `axt-verify`, Anthropic's open-source verifier for the Access Transparency transparency log (beta), has to rebuild each event's leaf, the log entry derived from the event's fields. It fails the event with exit status `1` when that rebuild is impossible, for example when a documented field is not a string, a field name occurs twice, or `type` is absent or is an unrecognized variant of an Access Transparency type.

The developer should feed `axt-verify events FILE` the events as the Activity Feed served them. Filtering out unrelated rows is unnecessary, because `events FILE` skips other activity types without failing them.